**The `cad_backend` field**

`cad_backend` is a field in the Claude for Manufacturing plugin that travels with every output that came from CAD, on the variant manifest and the geometry estimate alike. Its value is `fusion`, or `none` for anything hand-authored. The plugin's CAD adapter reference gives two reasons: a record with no backend cannot be told apart from one nobody thought to check, and when a second CAD connector appears, existing records must already carry the field they will be filtered on.